Whether a Claude.ai conversation took place in German, Japanese, Chinese, Spanish, French, or English made little difference to how often AI fluency behaviors appeared in Anthropic's February 2026 study. For most behaviors, the spread across these six language groups was no more than 3 percentage points. The study that reported this consistency was the AI Fluency Index, which measured 11 observable behaviors.